Elena, a program manager at a company with thousands of engineers, was preparing for the first leadership meeting about adopting Claude Code. She wanted to know which hard questions would be raised so that she could put them on the agenda herself.

Anthropic's May 14, 2026 article on Claude Code in large codebases notes that governance questions come up early in large organizations, especially those in regulated industries. It gives three examples. The first is who controls which skills and plugins are available; skills are packaged instructions for specific task types, and plugins bundle skills, hooks and MCP configurations. The second is how to prevent thousands of engineers from independently rebuilding the same thing. The third is how to make sure AI-generated code goes through the same review process as human-generated code.

Elena can open the meeting with those three items, treating them as examples rather than a complete list.